**Finding MCP examples for long-running tools, user input, and resource changes**

A long-running MCP tool may need progress reports, log messages, and cancellation handling, and the example covering these is `streaming`. Getting input from the user in the middle of a call is known as elicitation, and its example is named `elicitation`. Telling subscribed clients that resources have changed is shown in `subscriptions`. All three are found in the `examples/` directory of modelcontextprotocol/typescript-sdk, the MCP TypeScript SDK repository, and each one pairs a server with a client that can be run.